No benefit comes from a stronger model that is never asked. When Anthropic measured Claude pairings whose executor, the model running the loop, seldom or never sought advice, results either matched the executor alone within run-to-run noise or fell below it. The low case lost 7 points at roughly equal cost: a score of 61.7 on Chartography, from Claude Opus 5.5 at `low` effort, which consulted Claude Fable 5.1 once in 300 tasks. Any gain from the advisor tool, a beta feature, depends on the executor actually using it.